# Worked example: grading a resumed review against known changes

The Claude Cookbook's scheduled repository reviewer (Claude Agent SDK, Python; recipe published August 26, 2026) is tested on a demo repository whose bugs are known in advance.

**Run 1.** A correct first review reports both planted bugs: `app/config.py` copies the whole environment into the config and prints it, and `divide` in `app/math_utils.py` has no zero guard, so `average([])` raises `ZeroDivisionError`. The recorded run labeled the zero guard F1 and the leak F2.

**Between cycles.** The zero guard gets fixed, and a new file, `app/retry.py`, adds a retry loop with no limit.

**Run 2.** The follow-up passes `resume_session_id=first.session_id` to the recipe's `run_review` helper together with the follow-up schema. In the recording, both runs showed session `2d83a97b-27ff-403e-a067-2fb5b6474d9b`. The prompt has the agent re-list the files and read the current sources first, then fill in the reply:

| Asked for | Recorded outcome |
|---|---|
| `previous_review_id` | matched run 1's review id |
| `previous_finding_ids` | 2 of 2 recalled |
| still-valid findings, earlier ids kept | F2, the config leak |
| `resolved` | `['F1']` |
| new findings | F3, the unbounded retry |

The prompt also asks for the new review's id back in `review_id`. The last three rows are the three-part delta that a correct follow-up must show: one finding kept, one resolved, one new.

**Grading another attempt.** Wording and ids can differ from the recording, and extra lower-severity observations can appear. The zero guard may arrive as separate `divide` and `average` findings, in which case `resolved` holds whichever ids the fix covered. Proof of continuity comes from the printed `RESUME-LINK` fields, which compare sessions, review ids and finding ids.